Scope names in the Zoom Contact Center API are defined per operation, according to `contact-center.md`, the Contact Center reference in the partner-built Zoom plugin for Claude. The reference adds that operations frequently use granular scope names. Its instruction to developers reads: "Check the API Hub operation page for the exact scopes before implementation." The endpoint tables in the file give method, path, summary and operation ID, with no scope column.